**I'm building a budget for a self-hosted agent on the Claude Agent SDK. Should I spend my effort squeezing down container sizes to save money?**

Container size is usually the smaller part of the bill. When you host the Claude Agent SDK yourself, in TypeScript or Python, what you pay Anthropic for tokens typically exceeds container infrastructure cost by an order of magnitude or more. A minimally provisioned container costs roughly $0.05 per hour to run, whereas one long agent session can consume dollars' worth of tokens. Put token spend at the center of the budget and track it per session, because that figure normally drives the total far more than compute does.